# Listing tools in the Model Context Protocol: request and response types

A Model Context Protocol (MCP) client learns which tools a server has by sending the method `tools/list`. In the 2026-07-28 schema, that message has the type `ListToolsRequest`, and it travels from client to server as a JSON-RPC request.

`ListToolsRequest` inherits from `PaginatedRequest` and has four fields, none of them optional:

| Field | Type or value |
|---|---|
| `jsonrpc` | `"2.0"` |
| `id` | `RequestId` |
| `method` | `"tools/list"` |
| `params` | `PaginatedRequestParams` |

When the server handles the request successfully, it answers with a `ListToolsResultResponse`. This type is an envelope of three fields: `jsonrpc: "2.0"`, an `id` of type `RequestId`, and a `result`. The two names are easy to confuse, so it helps to remember that `ListToolsResultResponse` is the whole JSON-RPC message while `ListToolsResult` is only the object under `result`.

```
interface ListToolsResult {
  _meta?: ResultMetaObject;
  resultType: string;
  nextCursor?: string;
  ttlMs: number;
  cacheScope: "public" | "private";
  tools: Tool[];
  [key: string]: unknown;
}
```

Four members of `ListToolsResult` are required: the string `resultType`, the number `ttlMs`, `cacheScope` with one of its two allowed values, and `tools`, an array of `Tool` definitions for the tools the client can call. Two members may be omitted, namely `_meta` (a `ResultMetaObject`) and the string `nextCursor`. The index signature on the last line means that a result may also carry keys beyond these six.